The issuer's maximum lifetime is the upper limit on how long a client assertion may stay valid in signing in with Claude (beta). By default, that limit is 1 hour. A client assertion is the JWT that an identity provider issues to a confidential client's back end so that `auth.claude.com` can authenticate the app. Staying under the limit is required, but the lifetime should also be short, because a person who intercepts an assertion can use it until it expires.